# Abstract tools: what Claude Code teaches about agent design

An agent built on Claude does not follow a rigid, predefined sequence. It is handed an objective and a set of tools, and Claude figures out how to use the tools together to meet the objective. Because the developer does not dictate the steps, the choice of tools largely shapes what the agent can do.

The key principle is to give the agent reasonably abstract tools instead of hyper-specialized ones. An abstract tool performs a general operation that serves many tasks, while a hyper-specialized tool performs one narrow job.

Claude Code is a clear demonstration. Its tools include these generic, flexible ones:

| Tool | What it does |
|---|---|
| `bash` | Runs any command |
| `read` | Reads any file |
| `write` | Creates any file |
| `edit` | Modifies files |
| `glob` | Finds files |
| `grep` | Searches file contents |

Each entry describes a basic operation on commands or files, and none names a particular programming chore.

The tools that Claude Code lacks are just as instructive. It has no "refactor code" tool, no "install dependencies" tool, no "Run Tests" tool and no "Create Migration" tool. Those jobs still get done, because Claude works out how to accomplish them with the basic tools.

The result is reach. A tool set made of named chores would be built around the chores its authors thought of. With abstract tools, Claude Code handles countless programming scenarios that its developers never explicitly planned for.